Each dictionary in `mcp_servers` describes one MCP (Model Context Protocol) server for a Claude Managed Agents agent (beta). In the Python SDK the list is an argument of `client.beta.agents.create`, and a URL-based entry holds `type`, `name` and `url`. Authentication is absent from the entry: MCP credentials are stored in a vault, which a session attaches later.

```python
agent = client.beta.agents.create(
    name="MCP Agent",
    model="claude-opus-5-6",
    mcp_servers=[
        {"type": "url", "name": "my-tools", "url": "https://my-mcp-server.example.com/sse"},
    ],
    tools=[{"type": "mcp_toolset", "mcp_server_name": "my-tools"}],
)
```